After the previous developer left, Tomasz inherited a museum's ticketing database. He isn't sure how to connect to it, whether it is in good shape, why one report takes so long to run, or whether the whole thing should move to Postgres. He would like to know if one addition to Claude speaks to all of those worries.

The Supersql plugin, a SQL client and database client in the Claude marketplace, comes with skills, each devoted to a kind of database task. Its listing says they cover six topics: connecting to a database, a database health check, indexes, schema design, slow queries and moving to Postgres. Tomasz's connection trouble, health question, sluggish report and migration idea each match one of them. One condition applies: for Claude to reach the ticketing database itself, he needs the Supersql app on his Mac.